**Q: Known bugs and breaking changes in a Claude Code slash command: where do I write them down?**

Use two headings in the command's documentation comment, as the plugin-dev plugin's command-development skill describes in its `documentation-patterns.md` reference. TROUBLESHOOTING is for common issues and covers known problems, their solutions and workarounds. CHANGELOG is the version history: it records what changed and when, highlights breaking changes, and gives migration guidance. Known bugs therefore go in the first and breaking changes in the second. The template's sample text, which sits inside the HTML comment in the command file, reads:

```markdown
TROUBLESHOOTING:
  - If branch not found: Check branch name spelling
  - If permission denied: Check repository access

CHANGELOG:
  v1.0.0 (2025-01-15): Initial release
  v0.9.0 (2025-01-10): Beta version
```